**Question:** Adding a value under an existing project tag key with the Anthropic Go SDK. Which method? And how do I see the values already there?

**Answer:** Both operations are on the beta service `client.Beta.Organization.Apps.ProjectTagKeys.Values`, which works with /v1/organizations/apps/project_tag_keys/{project_tag_key_id}/values. Each method takes a context, the key's ID as `projectTagKeyID`, and a params struct.

```go
client.Beta.Organization.Apps.ProjectTagKeys.Values.New(ctx context.Context, projectTagKeyID string, params anthropic.BetaOrganizationAppProjectTagKeyValueNewParams) (*anthropic.BetaProjectTagValue, error)

client.Beta.Organization.Apps.ProjectTagKeys.Values.List(ctx context.Context, projectTagKeyID string, params anthropic.BetaOrganizationAppProjectTagKeyValueListParams) (*pagination.PageCursor[anthropic.BetaProjectTagValue], error)
```

`New` sends POST and returns a single `*anthropic.BetaProjectTagValue`. To see the existing values, call `List`, which sends GET to the same path and returns a `pagination.PageCursor` of `anthropic.BetaProjectTagValue` items.